Since last week's release, a hotel concierge kiosk shows "something went wrong" for brief server hiccups that it used to ride out unnoticed. The release changed one thing: so that throttled quick requests would drop to normal pace immediately, the Python client now uses `client.with_options(max_retries=0)` for calls to Claude Opus 5.5 with `speed="fast"`.

That setting reaches further than intended. Setting `max_retries` to `0` does make a fast mode request fail right away on a rate limit error, which is what a fallback to standard speed needs. It also disables the SDK's retries for other transient errors, including overloaded and internal server errors. The kiosk's fallback code has to resend those requests itself. In Python, that means catching `anthropic.APIConnectionError` and any `anthropic.APIStatusError` whose `status_code` is 500 or higher, trying again a limited number of times, and re-raising status errors below 500.